Two founders are arguing over a repetitive back-office chore: one wants an AI to work it out fresh each time, and the other wants ordinary scripts only. Aaron Dignan, Rocket Money's VP of Product & AI, thinks both camps are wrong. He calls the idea behind Rowan, the company's Claude-based financial agent, "third way engineering." In his view, most people are either "all in" on agents or stuck in a fully programmatic approach. To reason about it, he imagines superintelligence arriving tomorrow. It would almost certainly write code to automate a task such as canceling subscriptions, instead of treating it as a novel agentic problem over and over. His conclusion: "Let's behave as if that intelligence is already here, and build accordingly."